**A compile error on MCP tool results in TypeScript**

TypeScript code that reads properties directly from a Model Context Protocol (MCP) tool result can stop compiling even though nothing on the wire has changed:

```typescript
const city = result.structuredContent?.["city"] as string;
```

The compiler refuses property access on a value typed `unknown` until a narrowing guard has checked it. The field used to be declared as `{ [key: string]: unknown }`, an object with string keys, which misdescribed any non-object result. The deliberate, source-breaking switch of `structuredContent` to `unknown` was introduced by SEP-2106, created 2026-01-06 and now Final.